The bookkeeper at a wedding-planning app copies February's Claude cost from an internal dashboard into the ledger on March 1. Weeks later the dashboard shows a slightly different February total.

That dashboard reads the beta Usage and Cost Analytics API on Claude Platform (`GET /v1/organizations/analytics/cost`), whose data arrives with a delay. It typically lands within 4 hours and can take up to 24 hours, so a read on March 1 may have missed the end of February. Each response carries `data_refreshed_at`, which marks where complete data ends. For stable results, the dashboard should store a `data_refreshed_at` value it has already seen and set `ending_at` at or before it. The same applies to `/v1/organizations/analytics/usage`.

Even a closed month can still be revised, so the ledger needs a different figure: billed amounts should come from the invoice.